Kenji, a freelance backend developer on the Pro plan, prefers Claude Opus 4.6 for a migration job in Claude Code and wants the biggest working space that model offers. For Claude Opus 4.6, the 1M token context window (the amount of content the model can hold in a session) is something he has to choose. In Claude Code, he runs the `/model` command and selects this entry:

```
claude-opus-4-6[1m]
```

Because he is on Pro, one more condition applies: usage credits must be enabled before he can access the 1M window. That usage credit requirement for Claude Opus 4.6 is specific to Pro among the paid plans (Pro, Max, Ultra, Team, Enterprise). The 1M option belongs to Claude Code; Claude Opus 4.6 has 500K tokens in chat and 200K tokens in Claude Cowork.